A Claude data export doesn't preserve artifacts past the end of an account. The artifact links it lists can't be opened after the account is deleted or closed, and the export that Anthropic emails when a personal account closes doesn't include artifacts. Any artifact worth keeping should be saved beforehand, by opening it and exporting or downloading it if that's available.